**The "get the current date time" tool**

"Get the current date time" is the starting custom tool in the reminder project of the Claude Academy course "Claude with Google Cloud's Vertex AI". It gives Claude access to both the current date and the exact time, which solves the problem of Claude not knowing when "now" actually is. The course implements this tool first, using it to introduce how tool calling works before moving on to the other two tools.